Three tickets land at once on a Rust developer who maintains a translation helper for a publishing house: add request spans, add offline tests, and reach Claude through a cloud provider. He searches for three extra crates to install and finds himself unsure which are official.

All three pieces are optional parts of the Anthropic Rust SDK, which is in beta. They sit behind Cargo features, named switches that he turns on with one command pattern:

```bash
cargo add anthropic --features <feature>
```

For spans, the feature is `opentelemetry-0_33`. The mock client for tests comes from `test-util`. Cloud platform clients come from `bedrock`, `aws`, `vertex`, `google-cloud` and `foundry`. The same pattern covers the Admin API (`admin`), JSON schemas derived from his types (`schemars`) and the system's TLS library (`native-tls`). The reference at https://docs.rs/anthropic lists further features.